# Decision guide: compaction in conversations with async tools

On the Claude Messages API, async tools let a custom tool call receive a running result (a `tool_result` with `status: "running"`) first and late results afterward. Long conversations of this kind may need compaction, and only one of the two forms is usable.

## Which form?

| Form | How it's requested | With async tools |
| --- | --- | --- |
| On demand | The `compaction` parameter | Not available |
| At a token threshold | The `compact_20260112` edit | Supported |

Setting `compaction` returns a 400 error whenever `messages` contains a running result or a late result. Waiting for every call to end doesn't lift the restriction. The `compact_20260112` edit isn't that parameter, so choose it.

## Can the messages before a `compaction` block be dropped?

Work through these questions in order.

1. **Is the block's `content` `null`?** No summary was generated and the API ignores the block. Nothing was compacted, so keep the original messages.
2. **Was an async call running at the block?** A call counts as running if its latest result before the block has `status: "running"`. Keep the messages, and keep them after the call ends too. The call then takes later results as usual, whether or not the block has a summary. If you drop them, a request that carries a later result of that call returns a 400 error.
3. **Is there a summary with no call running?** You can drop the earlier messages. This also applies to a later `compaction` block: once one has a summary and no running call, everything before it can go. Any `tool_addition` or `tool_removal` block among the dropped messages is undone.

## Measuring the result

Token counting follows the same rules as a Messages request. Its total covers any call that Claude still receives after a compaction summary, plus the wait tool (which Claude calls to wait for results) and the text that the API adds to results.